**`web_fetch.allowed_domains`**

`allowed_domains` (List of String) is an attribute of the `web_fetch` entry in `tools.agent_toolset_20260401.configs` of the Anthropic Terraform provider's `anthropic_beta_agent` resource. It restricts the web_fetch tool to URLs whose host is a listed domain or a subdomain of one. Each entry is a plain hostname like "docs.example.com", with no scheme, port or path. The list holds at most 64 entries. An empty list is rejected, so the field should be omitted instead. It cannot be combined with `blocked_domains`.

```terraform
tools = [{
  agent_toolset_20260401 = {
    configs = [
      { web_fetch = { allowed_domains = ["docs.example.com"] } }
    ]
  }
}]
```